The gotchas file of tax-season-organizer, a skill in Anthropic's small-business plugin, notes that contractors paid via PayPal or Stripe may already receive a 1099-K form from those platforms. The skill therefore tells Claude not to instruct users to file 1099-NEC forms for all such contractors. Claude is to flag the overlap and defer to the accountant, since double-reporting is an issue that some accountants handle differently.